**Q: What does the metrics summary look like in the earnings-analysis skill from Anthropic's financial-services repository?**

Step 3 of the skill's workflow, "Extract Key Metrics," has Claude build a structured summary from this template:

```
REPORTED RESULTS vs. ESTIMATES:
─────────────────────────────────────────────────
                    Reported    Our Est    Consensus    Beat/(Miss)
Revenue             $X,XXX      $X,XXX     $X,XXX       $XX (X%)
Gross Margin        XX.X%       XX.X%      XX.X%        XXbps
EBITDA              $XXX        $XXX       $XXX         $XX (X%)
Operating Profit    $XXX        $XXX       $XXX         $XX (X%)
EPS (Adjusted)      $X.XX       $X.XX      $X.XX        $X.XX
EPS (GAAP)          $X.XX       $X.XX      $X.XX        $X.XX

KEY BUSINESS METRICS:
─────────────────────────────────────────────────
[Metric 1]          XXX         XXX        XXX          +X% YoY
[Metric 2]          XXX         XXX        XXX          +X% YoY
[Metric 3]          XXX         XXX        XXX          +X% YoY
```

The four columns hold the reported figure, our estimate, consensus, and the beat or miss. Six rows cover revenue, gross margin, EBITDA, operating profit, adjusted EPS and GAAP EPS (earnings per share). A second block follows for key business metrics, each with its year-over-year change.